An overnight session failed on one of Priya's machines, which run Claude Code's self-hosted runner. She goes looking for the debug log that used to be uploaded when a session ended, and no upload exists.

Claude Code 2.1.319 (November 6, 2026) removed the self-hosted runner's end-of-session upload of a session's debug log. The place to look is the runner host itself, where a failed session's log stays.

There is one exception: the log does not stay if `--remove-session-state` is set. Priya checks how that runner was started. If the flag is absent, she signs in to the host and reads the log there. If the flag is set and she wants logs from future failures to remain available, she runs the runner without `--remove-session-state`.